A gem for formatting sailing coordinates promises support for three Ruby releases, and its author checks them by keeping three separate virtual machines. He would like an agent to run the specs across all of them instead.

Claude Managed Agents (beta) fits if those releases are 3.1, 3.2 and 3.3, because a `cloud` environment's sandbox has exactly these installed. Typing `ruby` runs 3.3, the default. To reach 3.1 or 3.2, the agent sources that version's `use-ruby-*` script, which is on `PATH`, and the current shell then uses the chosen release. Bundler and RubyGems are there to manage the gem's dependencies.

His instructions to the agent can be short: run the specs on the default, source the script for 3.2 and repeat, then do the same for 3.1. Self-hosted sandboxes offer only what your worker provides.